A technical writer records screencasts of Claude Code for a training course. Faint gray text keeps appearing in the input box, guessing what he might type next, and it distracts viewers.

That gray text is a prompt suggestion, a prediction Claude Code shows in the prompt input. To turn suggestions off for the terminal he records from, he sets `CLAUDE_CODE_ENABLE_PROMPT_SUGGESTION` to `false` before launching:

```bash
export CLAUDE_CODE_ENABLE_PROMPT_SUGGESTION=false
claude
```

There is also a **Prompt suggestions** toggle in `/config`, which writes the `promptSuggestionEnabled` setting. The environment variable takes precedence over that setting, so suggestions stay off in his recording terminal even if the toggle is on. A variable set in the shell lasts only for that terminal session, which leaves his other terminals as they were.